Lucía notices that a few Claude requests in her invoice-processing service take far longer than the rest, yet each appears as a single successful step in the trace. She suspects hidden retries and has started patching the HTTP layer to count attempts. The `anthropic` SDK's OpenTelemetry tracing (beta) makes that patch unnecessary. One SDK span covers the whole API call, including retries, so she should not expect a separate span per attempt, and the span's duration includes the retried attempts.

The signal she wants is the `http.request.resend_count` attribute, which appears when the SDK retried. Filtering her `anthropic.messages.create` spans for the presence of that attribute shows which slow calls involved a retry.